**I've been setting `cwd` and `add_dirs` so my agent can find my project folders. Can I pass the same paths to Claude Managed Agents?**

No, local paths don't carry over. The Claude Agent SDK options `cwd` and `add_dirs` (in TypeScript, `additionalDirectories` for the second) point at directories on the machine where your process runs. Claude Managed Agents, in beta under the header `managed-agents-2026-04-01`, runs on Anthropic's infrastructure, and its built-in tools work in the session sandbox against `/workspace`.

The replacement is to upload or mount files as session resources. For any local file the agent needs to read, upload it through the Files API and mount it using `resources` (named `Resources` in C# and Go).